**The ID token signing algorithm setting in the Claude Console**

ES256 signs an app's ID tokens for signing in with Claude (a Beta Service) until the app is switched to RS256 in the Claude Console. The discovery document names both, but the app accepts just the one it is set to, with an exception while a switch is under way. Refreshes obey the setting too: once a switch takes effect, people who signed in beforehand also get refreshed ID tokens signed with the new algorithm.